"Check the models and set the retention mode" is the step of zero data retention (ZDR) setup on Amazon Bedrock that moves an account to `none`. It has four parts, in order: check each model's `allowed_modes` on `bedrock-mantle`, note the current mode, set `none` on `bedrock-runtime` and `bedrock-mantle`, and test the models the check didn't find. Leave the mode unchanged if the account or project serves Claude Fable or if a checked model lacks `none`. For an account or project set up for Enterprise Frontier Safeguards, ask your Anthropic account team before changing anything.